When Claude needs to fill in a PDF form, or to programmatically process, generate or analyze PDF documents at scale, the research-agent demo in anthropics/claude-agent-sdk-demos has a skill written for that situation. It handles text and table extraction, the creation of new PDFs, merging and splitting, and forms. That skill is named `pdf`, lives at `research-agent/.claude/skills/pdf/SKILL.md`, and carries a proprietary license whose full terms are in LICENSE.txt.